**Q: Could a plugin get around a shell deny by typing into Claude Desktop's terminal instead? How does `hipaa-default` look at that?**

A: Claude Code's `hipaa-default` mod reads a call of `run_in_terminal` on Claude Desktop's own `terminal` server as the `Bash` line it types, run from the folder in `cwd`. This applies to a mod's, a hook's or a watch's call. The line is checked against the denies that a mod's own `Bash` call meets at that start, and no allow counts, the sandbox's included. Where a deny covers the line, the call is refused, with the limits a rule has in `Bash`. `open_terminal_tab` is refused under a deny on the whole of `Bash`.